To build exam timetables for a community college, a developer chained four separate Claude calls: one to rephrase the constraints, one to propose schedules, one to look for clashes and one to discard the failures. The chain is awkward to maintain.

Those stages closely match what thinking does inside a single response. Thinking is Claude's reasoning before the answer. During it, Claude restates the problem, tries out approaches, checks the results and abandons any path that doesn't hold up. The answer is then written from that work.

A single Messages API request to `claude-opus-5-6`, with the room and course constraints in the prompt and `thinking` set to `{"type": "adaptive"}`, gives Claude room for these steps. The timetable arrives in a `"text"` block. For a readable summary of the reasoning while debugging the prompt, the developer can use `{"type": "adaptive", "display": "summarized"}`.